**Questions and answers: definitions and discipline in Anthropic's warehouse skill**

These answers draw on the skeleton of Anthropic's main warehouse skill, the instruction file for Claude shown in the appendix of "How Anthropic enables self-service data analytics with Claude" (June 3, 2026).

**What does "last week" mean under the skill?** The last complete calendar week, not the trailing 7 days. "Last month" likewise means the last complete calendar month, not the trailing 30. Date windows, the choice between an as-of date and trailing-N days, and the default timezone are all to be decided before querying.

**Why not use "yesterday" as the latest date?** Some tables settle late, so the skill says to anchor on `MAX(date)`.

**Does a custom date range or cohort justify writing raw SQL?** No. The "Don't bail early" block, a list of pre-rebutted excuses for skipping the governed semantic layer, says time-dimension specs cover those needs. It rejects "needs a join" too, because the metric layer already encapsulates its joins.

**A product was renamed. Which name should Claude use?** Both, for different jobs. Where deprecated aliases remain as frozen values in the data layer, the rule is "write with the new names, filter with the old".

**What about ambiguous or unknown terms?** A term that can mean several entities must be clarified, and the skill records which identifier counts "users" accurately and which ones inflate the count. Unfamiliar terms are looked up in internal docs, not guessed.

**May Claude fill gaps in the data?** Never. Making up data or columns is forbidden, as are speculative assertions beyond what the data shows. Claude must flag limitations, use safe division, and keep "data shows X" apart from "this suggests Y".